Claude Fable 5.2, Fable 5.1, Fable 5, Mythos 5.2, Mythos 5.1, Mythos 5, Opus 5.6, Opus 5.5, Sonnet 5.6 and Sonnet 5.5 all use adaptive thinking when a Claude Messages API request leaves out the `thinking` field. Adaptive thinking means that Claude determines whether and how much to think. These ten models return a 400 error when `thinking.type` is `"disabled"` (no thinking), and also when it is `"enabled"` (deprecated extended thinking).